# Cheat sheet: keeping an agent's context and environment current with hooks

The Claude Agent SDK runs hook callbacks on agent events. Two different needs often get confused: adding text to what Claude sees, and refreshing the application's environment when something changes.

## Adding context

Use `UserPromptSubmit` to attach extra context to a prompt. It fires on each prompt submission, including turns that Claude Code begins on its own, and it is available in Python and TypeScript.

Use `PostToolBatch` to add guidance after tool work. It waits until a full batch of tool calls has resolved, then fires a single time before the next model call, which fits injecting conventions once for the batch. It is TypeScript-only.

## Checking what was loaded

Use `InstructionsLoaded` to audit instruction files. It fires whenever a `CLAUDE.md` or rules file enters the context. Only the TypeScript SDK has it.

## Refreshing the environment

These four events are also TypeScript-only:

| What happened | Event | Typical response |
| - | - | - |
| A configuration file changed | `ConfigChange` | Reload settings dynamically |
| A watched file was modified, created or deleted | `FileChanged` | Reload configuration as project files change |
| The session's working directory changed | `CwdChanged` | Load that directory's environment variables |
| A working directory was added during the session | `DirectoryAdded` | Install the new repository's dependencies |

## A quick test case

Suppose a user adds a second repository partway through a session, and the working directory later moves into it. The addition triggers `DirectoryAdded`, the move triggers `CwdChanged`, and a rules file loading into context triggers `InstructionsLoaded`. In a Python application, `UserPromptSubmit` is the one event on this sheet that can be registered.